A university runs Slack Enterprise Grid, with a workspace per faculty. Amara, the platform admin, sees Claude answering in a channel shared by Engineering and Physics while staying silent in one shared by Engineering and the Medical School.

Pairing explains the difference. Pairing links a Slack workspace to a Claude organization, and Claude Tag, the Claude that works in Slack channels, depends on it in channels shared across Grid workspaces:

- All the workspaces are paired to the same Claude organization: Claude Tag answers.
- They are paired to different Claude organizations: it does not answer.
- One workspace isn't paired to any Claude organization: it can answer when the app is installed for the entire Slack organization.

Amara checks and finds that the Medical School's workspace is paired to a separate Claude organization, which puts that channel in the second case.